**What is the `mining` skill in Anthropic's cwc-workshops repo for?**

It belongs to Agent Battle, a 45-minute hands-on workshop demo on Claude Managed Agents, found in the anthropics/cwc-workshops GitHub repository. In Agent Battle, a participant configures an agent that drives a Minecraft bot, and the goal is to mine the most diamonds. The skill lives at `agent-battle/skills/mining/SKILL.md`, and its frontmatter names and describes it this way:

```
---
name: mining
description: Where diamonds spawn in Minecraft 1.20.
---
```

The body of the file gives the agent short guidance on finding and collecting diamond ore.